After asking for an email to be recorded, the owner of a two-person translation agency wants to check the result without hunting through HubSpot. She needs to know what was written, on which sale, and whether anything new was added.

The report step of the log-email example in the crm-autopilot skill, from Anthropic's small-business plugin, shows the closing message, using sample data:

> Logged email activity to Acme Q2 Expansion:
> *"Sarah confirmed 50 seats at USD 360/seat (USD 18K). Signed SOW coming Friday."*
> Timestamped yesterday 4:12pm. No contact created — Sarah was already on the deal.
> [HubSpot: Acme Q2 Expansion]

The message names the deal that received the email activity, quotes the logged summary, gives the timestamp, states that no contact was created, and ends with a reference to the deal in HubSpot.